Mei works across a dozen sibling checkouts, and the commands Claude Code runs for her constantly touch files all over her disk. Listing each path has become a chore. She is happy for commands to reach her files, but she still wants limits on which hosts they can contact.

Claude Code's sandbox isolates Bash commands from both the filesystem and the network on macOS, Linux and WSL2, and the filesystem half can be switched off alone. The setting `sandbox.filesystem.disabled` turns off filesystem isolation while keeping network isolation in place.

Placement matters for this key. Its scope is user or managed settings only, so Mei puts it in `~/.claude/settings.json`, or her organization deploys it through managed settings. It cannot go in a repository's project file, `.claude/settings.json`, or in the local file, `.claude/settings.local.json`.